**Why does Claude say "Unverified" while my connector's app is open?**

Claude can put the **Unverified** mark on a connector while its interactive app, the interface it displays inside the conversation, is open. The mark goes with the Custom label. A Custom connector was added by its address, not from the Connectors directory, and Anthropic hasn't reviewed it.

Custom is one of three verification labels, alongside Verified and Community, that indicate how closely Anthropic has reviewed a connector. Since the connector's developer provides the app and is responsible for its content, decide how much to rely on it by how much you trust that developer.